# How to point Office agents at your own OpenTelemetry collector on Claude Enterprise

These steps apply to Claude Enterprise organizations that authenticate with Claude through OAuth and want audit telemetry from Office agents, Claude's add-in for Microsoft Office, delivered to a collector they operate. Running your own OpenTelemetry (OTEL) collector puts retention, encryption, and SIEM or observability integration under your control. Direct-provider deployments (Amazon Bedrock, Google Vertex AI, or a gateway) can also use a custom collector, but they configure it through other channels.

1. **Prepare an HTTP receiver.** The add-in exports over OTLP/HTTP, the HTTP form of the OpenTelemetry protocol, and posts to `{your_url}/v1/traces`. It runs in an Office WebView, which is why gRPC isn't supported. A gRPC setting is rejected at configuration time.
2. **Open the admin console.** An organization administrator goes to Organization settings > Office agents in the Claude.ai admin console.
3. **Enter `otlp_endpoint`.** Supply the collector's base URL only, since the add-in adds `/v1/traces` itself. HTTPS is strongly recommended. For example, `https://otel-collector.your-domain.com` results in traces sent to `https://otel-collector.your-domain.com/v1/traces`.
4. **Enter `otlp_headers` if the collector needs authentication.** This setting is optional and follows the OpenTelemetry spec format:

```
key1=value1,key2=value2
```

Two consequences deserve attention before the change is made. The setting takes effect organization-wide. It is also a redirection: with a custom endpoint in place, your collector becomes the only destination for this telemetry, and Anthropic does not receive a second copy of the spans.